**makebox-crm-api**

`makebox-crm-api` is a component of AI CRM by MakeBox, a plugin in the Claude marketplace. The listing gives it two tasks. It chooses a tool that is available in the current MakeBox CRM connection, and it explains unsupported operations. CRM means customer relationship management, and the plugin works with an authorized CRM location through MakeBox MCP.